**Five checks that close a deck review**

Five conditions are ticked off at the end of a presentation check in Anthropic's Pitch Agent plugin. The numbers are reconciled, the narrative matches the data, the language meets IB (investment banking) standards, the charts are sourced, and the formatting is consistent. Each is written as a Markdown checkbox, for example:

```markdown
- [ ] Charts sourced
```

The ib-check-deck skill in the anthropics/financial-services repository groups these five boxes as the Final Checklist of its Deck Check Report template.